The Unfixing Exercise is Phase 8 of the Parameter Fixation Strategy reference in Anthropic's bio-research plugin, intended for escaping a rut. After describing the over-constrained project, the scientist makes three tries. The first unfixes the system and keeps question and tool. The second unfixes the tool and keeps system and question. The third unfixes the question and keeps system and tool. The reference's evaluation rule is that if any unfixed version seems better than the original, the project was over-constrained.